**Does a memory store or vault disappear with the session?**

Developers about to delete a Claude Managed Agents (beta) session may worry about having to rebuild what it used. A memory store stays. So do the vault, the skills, the environment and the agent, since each one exists independently of the session, and files uploaded through the Files API also remain. What goes away for good is the session's record, events and sandbox, plus the files that the session generated itself. Those generated files are session-scoped, and downloading them before the delete is the way to keep them.